**How to keep MCP Inspector secrets across Docker restarts**

These steps apply to the MCP Inspector v2 Docker image.

1. **Decide whether you need persistence.** A container has no OS keychain. With nothing mounted on `/home/node/.mcp-inspector`, the Inspector holds secrets such as OAuth tokens in memory for the session, and they are lost when the container exits.

2. **Know what the volume changes.** Mounting a volume on `/home/node/.mcp-inspector` keeps your server list, and it also moves secrets into a `secrets.json` file on that volume. The file is plaintext until you provide a key. Root can read it, as can every member of the host's `docker` group (which is equivalent to root) and anyone who gets a backup, snapshot or copy of the volume.

3. **Provide the key as a file.** Deliver the encryption key as a Docker or Compose secret and point the Inspector at it:

   ```
   MCP_INSPECTOR_SECRET_KEY_FILE=<path to the key file in the container>
   ```

   Avoid `-e MCP_INSPECTOR_SECRET_KEY=…`. A key passed that way is visible to anyone who can run `docker inspect` or `docker exec`.

4. **Set exactly one key variable, and check the file.** The store refuses to read or write when both `MCP_INSPECTOR_SECRET_KEY` and `MCP_INSPECTOR_SECRET_KEY_FILE` are set. It also refuses when `MCP_INSPECTOR_SECRET_KEY_FILE` has an empty value, or when the key file is missing, unreadable or empty. In none of these cases does it fall back to plaintext, so a broken secret mount produces a refusal instead of an unencrypted file.